Staying in control matters when an agent keeps work moving without constant prompting, and Anthropic points to decision cards, standing rules and browser handoff as the means of doing so. These three controls belong to Anthropic's app for busy professionals in which Claude is a proactive agent that reaches the user first. That app is Claude Duet.